`/api/room/register` is the example backend endpoint in the Zoom plugin's breakout room guide, which recommends using an app's own backend to sync state across rooms. On room entry, the Zoom App's frontend POSTs JSON with `roomUUID`, set to the current `meetingUUID`, and `parentUUID`, the original meeting's UUID, falling back to `meetingUUID` in the main room.

```javascript
async function registerRoom() {
  const { meetingUUID } = await zoomSdk.getMeetingUUID();
  const context = await zoomSdk.getMeetingContext();

  await fetch('/api/room/register', {
    method: 'POST',
    headers: { 'Content-Type': 'application/json' },
    body: JSON.stringify({
      roomUUID: meetingUUID,
      parentUUID: context.parentUUID || meetingUUID,
    })
  });
}
```